On a 79-task set run with Claude Managed Agents, one model at `medium` effort passed 93% of attempts in a single run, for about $0.011 USD per passed attempt. The same model, at the same level (its default), answered 85% of GPQA Diamond correctly. Claude Opus 5.5 and Claude Sonnet 5.5 each reached 91% there, but this model's cost per correct answer was about a twentieth of the former's and about a tenth of the latter's. Both Anthropic measurements belong to Claude Haiku 5.5.